**Bash tool and prompt caching**

Bash is classed as a standard client tool on the Claude API, with no special prompt caching interaction. A request that includes the bash tool is subject to the usual cache behavior, in which the prefix runs from `tools` to `system` to `messages` and a change at one level invalidates that level along with everything following it. No bash-specific rule is layered on top of that hierarchy.